**Q: When were MCP Roots, Sampling and Logging scheduled to become deprecated?**

SEP-2577, a Standards Track proposal for the Model Context Protocol (MCP) created on 2026-04-14 and now in Final status, tied the deprecation to the next MCP specification release. At the time, that release was planned for June 2026. The proposal covered three features: Roots (`roots/list`, `notifications/roots/list_changed`), Sampling (`sampling/createMessage`, `ClientCapabilities.tasks.requests.sampling`) and Logging (`logging/setLevel`, `notifications/message`). June 2026 was a plan and not a guarantee, and SEP-2577 is kept as a historical record of the accepted design. For binding requirements, check the current MCP specification and its changelog.